OnChainDiligence helps answer three questions about autonomous-agent payments, according to its Claude marketplace listing. The first concerns permission: what an agent was permitted to do. The second concerns claims: what an external provider claimed happened. The third concerns proof: what verifiable evidence establishes afterward. The listing describes the product as independent evidence and reconciliation infrastructure.